NetSuite AI Companion is a plug-in listed in the Claude plugin marketplace and described there as compatible with Claude. Its job, in the words of the listing's tagline, is to "Guide AI assistants using NetSuite AI Connector." The plug-in is aimed at the assistant's side of the work: it directs how an AI assistant proceeds when it uses NetSuite AI Connector.